Five Android artifacts in the `us.zoom.videosdk` group, covering core, video effects, annotation, whiteboard and broadcast streaming, can be declared in the app module of a Zoom Video SDK Flutter project:

```kotlin
dependencies {
  implementation("us.zoom.videosdk:zoomvideosdk-core:2.3.10")
  implementation("us.zoom.videosdk:zoomvideosdk-videoeffects:2.3.10")
  implementation("us.zoom.videosdk:zoomvideosdk-annotation:2.3.10")
  implementation("us.zoom.videosdk:zoomvideosdk-whiteboard:2.3.10")
  implementation("us.zoom.videosdk:zoomvideosdk-broadcast-streaming:2.3.10")
}
```

Version 2.3.10 is the one shown in the Flutter setup guide of the Zoom plugin for Claude. That guide prescribes these declarations under one condition: Java compilation has failed with `ZoomVideoSDKDelegate not found`.